A freight-brokerage agent on Claude Mythos 5.1 stopped re-rendering its system prompt so that earlier reasoning would survive. Unexpectedly, its cache-hit numbers rose the same day, before the planned spending review had begun.

This overlap is normal on the Claude API. Claude Mythos 5.1 has preserved thinking, which invalidates `thinking` blocks that follow any change to content already sent. Most edits that invalidate thinking also restart the prompt cache, so a thinking fix usually shows up in cache hits too.

The `/claude-api` workflows `cost-optimize` and `preserved-thinking-migration` are siblings, and the first is not a prerequisite for the second. The team could fix thinking breaks without waiting for the review. When `cost-optimize` later audits for mid-task cache-breakers, a prefix edit found there is the same finding as a thinking break and needs no second ticket.